**My batch job removing Slack channels from Claude Tag fails on some requests. How should I sort the errors to know what to read?**

Split them by status code. A `400` from Remove Slack Channel points you to the channel removal rules, which are part of the Claude Tag channel and workspace rules covering setup, removal, and Enterprise Grid. For any other failure, go to Claude Tag API troubleshooting.

Two behaviors are worth knowing as you investigate. The API usually refuses a removal while Claude is on in the channel, and requests that use the ID of an already removed channel return `404`. The Claude Tag API is a beta feature, and only Claude Enterprise organizations can use it.